Veterinary clinics buy a visit-summary tool from a small vendor, and different resellers want it to reach Claude through different clouds. The Java developer has begun sketching separate request code for each cloud.

The Anthropic Java SDK already handles this with a `Backend`, a platform-specific implementation that ships in its own dependency. The platform artifact is installed alongside the base `anthropic-java` dependency, at the same version, and does not replace it. For Microsoft Foundry in Gradle:

```kotlin
implementation("com.anthropic:anthropic-java:3.27.0")
implementation("com.anthropic:anthropic-java-foundry:3.27.0")
```

The `Backend` then goes to `.backend()` on `AnthropicOkHttpClient.builder()`:

```java
AnthropicClient client = AnthropicOkHttpClient.builder()
    .backend(FoundryBackend.fromEnv())
    .build();
```

Other artifacts follow the same pattern: `anthropic-java-bedrock` for Amazon Bedrock, `anthropic-java-vertex` for Claude Models on Google Cloud (Google managed), and two beta integrations, `anthropic-java-aws` for Claude Platform on AWS and `anthropic-java-google-cloud` for Claude Models on Google Cloud (Anthropic managed).